Marta, who builds a small game server, has let her sandboxed test scripts connect to servers on her own Windows PC. One script addresses the PC by its home-network address rather than `localhost`, and that connection is still refused.

Opening loopback in Anthropic Sandbox Runtime (srt) on Windows (alpha) covers only the loopback addresses, `127.0.0.0/8` and `::1`. Connections to any non-loopback address stay blocked, and that includes the machine's own LAN address. If her server listens on loopback, the script can use a loopback address instead.

There is one exception inside the loopback range as well. Port `1` remains blocked even with `network.allowLocalBinding` on, because srt uses it so that the sandbox can check its own fence, meaning the network restriction around sandboxed commands.